A call named `screenshot` is ambiguous in a Claude Messages API application that declares both `computer_toolset_20260801` and `browser_toolset_20260801`, and a custom tool could carry a member's name too. The `input` has no `action` field to inspect, only the member's own parameters. The reliable dispatch key is a pair from the `tool_use` block: `name`, which identifies the member, plus `toolset_name`, which reads `computer` or `browser`.